Researchers in a battery-materials lab want Claude Fable 5.2 to propose explanations for an anomaly nobody has accounted for. There is one question and no deadline, and token spend is not a concern. The developer supporting them also wants to learn the best this model can possibly do on the lab's problems.

Both goals point to `max`, the top effort level. Effort determines how much Claude Fable 5.2 thinks, how long a turn takes and how many tokens it uses. `max` exists for measuring the model's ceiling and for the rare task where time and tokens don't matter. It is most reasonable on open-ended problems such as scientific discovery and mathematics.

The costs are real: turns at `max` are slow and use many more tokens than at `xhigh`. The lab's routine literature questions belong at a lower level.